**My setup script creates an agent with `ant`, and the next step needs only its ID. What's the cleanest way to grab it?**

Use two global flags of the Anthropic CLI together. `--transform` applies a GJSON path (an expression that selects fields from JSON) to the response, and `-r`, long form `--raw-output`, prints the result without quotes when it is a string, following jq's behavior.

```sh
AGENT_ID=$(ant beta:agents create --name "My Agent" --model '{id: claude-sonnet-5-6}' \
  --transform id -r)
ant beta:agents retrieve --agent-id "$AGENT_ID"
```

Here `--transform id` narrows the response to one field, and `-r` leaves the bare value, ready for the next command. The `beta:` prefix is there because agents are a beta resource, and `ant` sends the matching `anthropic-beta` header for you.